**Checking links and rephrasing questions**

Seeing every side of a political issue takes some work by the person using an AI model. Having the model collect evidence is only the first half of one step, because the user should then look at the links personally. Posing the same question again from another angle is a second useful habit. Anthropic recommends both practices for political discussions with AI, including Claude.